A city council portal holds scanned-to-text bylaws, PDF budget reports and itemized meeting agendas. Its developer wants residents to get answers with pointers back to these materials and needs to know which part of the work is hers.

Citations on the Claude API runs in three stages:

1. She provides documents and sets `citations.enabled=true` on each. The supported formats are PDFs, plain text and custom content documents, the last being a list of content blocks she defines.
2. The API processes the documents by chunking them, which sets the smallest unit that can be cited.
3. Claude responds with claims and the citations that support them.

Her part is the first stage plus displaying the results. The budget reports fit the PDF format, the bylaws fit plain text, and the agenda items can go in as custom content blocks.